The two transports of the Managed Agents MCP server (TypeScript), in anthropics/claude-quickstarts, differ in reach and exposure. Stdio works only with Claude Desktop and Claude Code, because browser claude.ai can't spawn a local process. HTTP reaches claude.ai, but the URL becomes public and the bearer token is the gate in front of the tools. The server compares the token in constant time, never logs it, and answers a wrong one with a bare 401. The quickstart warns not to deploy without TLS and to rotate the token like any API key.